A wine label copywriting tool runs on Claude Models on Google Cloud (Anthropic managed). Its developer wants all model work done in the US and hoped to set that once for the workspace, but the Claude Console won't let her edit the values.

On this platform, every workspace allows all inference geos (the locations where model inference can run) and uses `"global"` as its default. The Console displays both settings as read-only. US-only inference therefore has to be requested on each call by setting `inference_geo: "us"`, which Claude 4.6 and later models support. A request that omits the parameter falls back to `"global"` and may run in any available geography.

Workspace geo, the separate setting for storage at rest and endpoint processing, is not configurable on this platform either. Every workspace uses `"us"`, and the **Workspace geo** field doesn't appear in the Console.